**Q: What stops the Claude Science agent from running code or deleting files on its own?**

A human-approval broker stands between the agent and those actions. In Claude Science the broker gates thirteen action kinds, among them code execution, network grants, host file access, deletions, MCP tool calls, remote compute dispatch, and skill persistence.

When the agent requests one of these actions, the request surfaces as a single approval card with three scopes: allow once, allow for this project, or allow always. Those choices are not permanent. Every decision can be reviewed or revoked from one permission screen, so a scientist who chose "always" for an action can withdraw that permission later.